Software development lifecycles change fundamentally for engineering teams once agentic coding solutions take part in the work, in Anthropic's account. Such tools help generate code, review it and debug it. Their help extends to tasks that Anthropic calls more robust, including prototyping features and migrating code. The agentic coding solution that Anthropic's Enterprise AI Transformation Guide names for this engineering use case is Claude Code.